# How to pull daily Claude API costs with the Admin Cost API in Python

Anthropic's Admin API reports an organization's Claude API spending through the `cost_report` endpoint under `https://api.anthropic.com/v1/organizations`. You need an Admin API key from the Claude Console (format `sk-ant-admin...`), kept in an environment variable.

**1. Choose the window.** The Claude Cookbook's Usage & Cost Admin API guide snaps both timestamps to the start of the day in UTC and formats them as `%Y-%m-%dT%H:%M:%SZ`.

**2. Send a GET request** with `starting_at`, `ending_at`, `bucket_width` and `limit`. A bucket is a fixed time interval holding aggregated data. This endpoint offers only `1d` buckets and returns at most 31 of them per request, which is why `limit` is capped with `min(days_back, 31)`.

```python
import os
from datetime import datetime, time, timedelta
import requests

days_back = 7
end_time = datetime.combine(datetime.utcnow(), time.min)
start_time = end_time - timedelta(days=days_back)

response = requests.get(
    "https://api.anthropic.com/v1/organizations/cost_report",
    headers={
        "anthropic-version": "2023-06-01",
        "x-api-key": os.getenv("ANTHROPIC_ADMIN_API_KEY"),
        "Content-Type": "application/json",
    },
    params={
        "starting_at": start_time.strftime("%Y-%m-%dT%H:%M:%SZ"),
        "ending_at": end_time.strftime("%Y-%m-%dT%H:%M:%SZ"),
        "bucket_width": "1d",
        "limit": min(days_back, 31),
    },
    timeout=30,
).json()
```

**3. Walk the buckets.** The response holds a `data` list. Every bucket in it carries a `starting_at` timestamp and a `results` list. The first ten characters of the timestamp give the date, and the day's cost is the sum of `amount` over all results.

**4. Convert to dollars.** Amounts are in minor units, so divide the sum by 100 for US dollars.

```python
for bucket in response["data"]:
    date = bucket["starting_at"][:10]
    minor = 0
    for result in bucket["results"]:
        amount = result.get("amount", 0)
        if isinstance(amount, str):
            try:
                amount = float(amount)
            except (ValueError, TypeError):
                amount = 0
        minor += amount
    print(date, f"${minor / 100:.4f}")
```

Priority Tier costs will be missing from these figures, because they never appear in `cost_report`.